**Plan review: lowering a coding agent from Claude Sonnet 5.5 `high` to `medium`**

*Proposal under review:* "Our repository agent on the Claude API uses Claude Sonnet 5.5. Set effort to `medium`. That is probably the default already, and it should cut cost."

*Comment 1: the default is wrong.* Effort is the level that trades cost for intelligence on one model, and its default differs by model. Claude Sonnet 5.5 defaults to `high`. The `medium` default belongs to Claude Opus 5.5, while Claude Fable 5.1 and, on the Messages API, Claude Fable 5.2 default to `high`. The proposal is a real reduction.

*Comment 2: state the accuracy cost.* Anthropic measured this change on its internal agentic-coding benchmark, 370 repository tasks graded by the repositories' own tests, using a plain API agent and a 128,000-token output cap. Claude Sonnet 5.5 at `high` scored 77.8% for $0.33 USD per attempt. At `medium` it scored 62.7% for $0.16 USD. The lower setting costs about 48% as much per attempt and gives up about 15 points.

*Comment 3: show the step upward as well.* Claude Opus 5.5 at its default `medium` solved 86.6% of attempts for $0.84 USD. Sonnet 5.5 at its default sits about 9 points below that for about two fifths of the cost. Opus 5.5 at `low` scored 74.8% for $0.35 USD, close in price to the present Sonnet 5.5 setting.

*Request:* run both Sonnet 5.5 settings on our own tasks and compare cost per completed task before merging, since these benchmark costs are per attempt.